**Q: I think `sra_geo_fetch.py info` can write its results to a file rather than only showing them. Correct?**

Correct. In the nextflow-development skill of Anthropic's bio-research plugin, the `info` subcommand of `sra_geo_fetch.py` gathers metadata about a GEO study, such as its title, organism, sample and run counts, data types and estimated download size. Adding `-o` followed by a filename saves that study information as JSON. For the study GSE110004 the command looks like this:

```bash
python scripts/sra_geo_fetch.py info GSE110004 -o study_info.json
```

Here the GEO study's information ends up in `study_info.json`.